**Q: New to Claude Cowork. Where do I hook it up to PagerDuty or Slack, and who decides what it can see?**

Open Customize → Connectors in Claude Cowork. Connectors are what let Cowork work directly with your systems, such as PagerDuty, Slack or GitHub, and that direct access makes it more powerful. For example, with the PagerDuty connector in place, Cowork can pull the pages from your on-call shift itself when it writes a handoff brief, and with Slack connected it can read your incident channels. As for access, that decision is yours: you control the permissions and the access that Cowork gets.